# Reply to an Internal Ticket: "Will someone email us before our Claude model on AWS retires?"

Hi Tomás,

Please don't plan around an email. Anthropic sends retirement emails to customers with active deployments of the affected model on the Claude API. Anyone who reaches Claude through a cloud platform is told to check the dates that apply to them instead, and that advice covers cloud platforms Anthropic itself operates.

Your ticket says "AWS", and two different offerings fit that word:

- **Claude Platform on AWS** is operated by Anthropic. The dates on Anthropic's model deprecations page cover it, just as they cover the Claude API, Microsoft Foundry and Claude Models on Google Cloud (Anthropic managed). When one of these four platforms has a different date for a model, the page prints that date next to the platform's name, so look for yours.
- **Amazon Bedrock** is operated by a partner and sets its own retirement schedule. A model's status and dates there can differ from Anthropic's. Use the Bedrock model tables, one for `bedrock-mantle` and one for `bedrock-runtime`.

Retirements are announced in advance on the model deprecations page, and for publicly released models Anthropic gives at least 60 days' notice.

Once your model is marked Deprecated (still working, no longer recommended, with a replacement and a retirement date assigned), your team has this work to do:

1. Choose the recommended replacement or another active model.
2. Test the application thoroughly on it, well before the retirement date.
3. Update the code as soon as possible, and move all usage before that date, because requests fail after retirement.
4. Contact Anthropic's support team if you need help with the migration.

I also suggest naming someone to check the deprecation documentation regularly, which Anthropic lists among its best practices.